Nimbus Land's Claude marketplace listing says the plugin's work continues after an app is deployed. Claude keeps the app running by checking its status and reading its logs, errors and build logs. It can also set environment variables, with secret values staying masked, rebuild the app, and run one-off commands such as migrations.